Embedded eSignature workflows are covered by six tools that Claude can use, arranged in three pairs. For invites there are `create_embedded_invite` and `create_embedded_invite_from_template`. Sending has `create_embedded_sending` and `create_embedded_sending_from_template`, while the editor has `create_embedded_editor` and `create_embedded_editor_from_template`. The second tool in every pair is the template variant. They come from the SignNow MCP server, which connects Claude to a SignNow account.